**Who retries a refusal in a batch job?**

In a batch job on the Claude API, the developer does. A nightly batch that produces some refusals needs its own step that picks out the refused requests and sends them again. The API won't move those requests to another model, because server-side fallback (the beta enabled by `server-side-fallback-2026-07-01`) isn't supported for batches. Asking for it anyway makes things worse: a request carrying that feature's parameter causes a 400 error for the full batch. The fix is to strip the `fallbacks` field from the batch's requests and do the retries yourself.